**Worked example: resolving a math standard from its code**

Two teachers ask for lessons through the `k12-lesson-plan-creation` skill from anthropics/k12-teacher-skills, with the Learning Commons Knowledge Graph connected. One names `3.NF.A.1` and the other names `2.OA`.

For every subject, the skill resolves the standard with `find_standard_statement` and forbids using `find_curriculum_lessons` for that purpose. It passes `academicSubject` when the subject is known, and `jurisdiction`, meaning the U.S. state, when the state is known. Here the subject is mathematics and neither teacher has given a state.

```
find_standard_statement(code="3.NF.A.1", academicSubject="Mathematics")
find_standard_statement(code="2.OA", academicSubject="Mathematics")
```

A code search is a prefix match: it covers the code itself and everything beneath it. Since `3.NF.A.1` is a leaf, the first teacher's search returns just that standard. Since `2.OA` is a parent, the second returns `2.OA` plus all `2.OA.*`.

A choice can follow. Any returned standard that has children lists them in its `subStandards` array, and the skill directs Claude to use whichever fits the request best, either the standard or one of its sub-standards.

Once a standard is chosen, three items are taken from it:

1. The statement text, word for word. Where the statement is divided into lettered sub-parts, the quote is limited to the sub-part or sub-parts that the lesson targets, and the parent appears by code.
2. Its `code`.
3. Its `caseIdentifierUUID`, which is stored because all subsequent Knowledge Graph calls require it.